**`stop_reason` as the branch condition for refusals**

`stop_reason` is the field that Claude API refusal handling should branch on. The refusal's `category` and `explanation` fields are unsuitable for that job, because both are `null` whenever the refusal maps to no named category. Sending the request again doesn't populate them. An application therefore needs wording of its own for the user, as in this Python branch:

```python
if response.stop_reason == "refusal":
    message = "We couldn't answer that request."
```